**An artifact entry has two identifiers. Which one fetches the document?**

*New to the Compliance API. Get chat messages gave me this, and I want the actual contents:*

```json
{
  "id": "claude_artifact_01HqRsTuVwXyZa2BcDeFgH4J",
  "version_id": "claude_artifact_version_01KmNpQrSt3UvWxYz5AbCdEfG",
  "title": "Dashboard Requirements Draft",
  "artifact_type": "text/markdown"
}
```

Send the `version_id`. Anything listed under a message's `artifacts` array is downloaded by `version_id`, while entries under `files` and `generated_files` are downloaded by `id`. The identifier is half of the job: each of the three arrays has a content endpoint that belongs to it, and the value has to go to the endpoint for the array where you found the entry. These endpoints are for Claude Enterprise organizations and need a Compliance Access Key with the `read:compliance_user_data` scope.